A finance partner who works with an engineering department has been told that a generated productivity report will soon land on her desk each sprint. She would like to see an example before the team connects its ticket system or gathers any usage numbers.

An example already exists. In the GitHub repository anthropics/claude-code-monitoring-guide, the Claude Code ROI Measurement Guide, a sample report is saved in the file `sample-report-output.md`. It was generated by the Claude Code ROI report generation prompt, and `report-generation-prompt.md` links to it under the heading "Sample Output".

She can open that file and read it next to the prompt, which asks Claude to combine Claude Code metrics with Linear sprint data in a seven-part report that includes cost analysis and a before-and-after productivity comparison. The metric values written in the prompt are sample data, to be replaced with her team's actual telemetry.